Marta wrote a four-page explanation of her company's new internal build tool. Colleagues say they gave up before finding the command that runs it, which sits on page three after a history of the project.

Two principles from the `documentation` skill in Anthropic's Engineering plugin describe what went wrong. The first, "write for the reader", comes with a question: "Who is reading this and what do they need?" Marta's readers are developers who need to run a build. The second, "start with the most useful information", is explained as "Don't bury the lede", meaning the most important point should not be hidden further down. Applying both, she names her audience, decides that the run command is what they need most, moves it to the top of page one, and puts the history after it.